Claude API service tiers, which Anthropic marks as legacy, are offered through the Messages API for a select group of seven models. That group is Claude Haiku 4.5, Claude Sonnet 4.6, Claude Opus 4.5, Claude Opus 4.6, Claude Opus 4.7, Claude Opus 4.8 and Claude Fable 5. Calling a supported model is not enough to get Priority Tier, the tier that the API serves ahead of all other requests: the organization also needs an existing capacity commitment, and such commitments can no longer be purchased.